The trade-study-report skill in the Claude for Manufacturing plugin asks whether any option never wins under any plausible weighting of the criteria. According to the skill, an option that loses across the entire plausible range is not a close alternative and is "not actually in contention." The trade-study memo should say so, and it can recommend dropping the option from further consideration instead of carrying it forward as a hedge.